The many-image dimension limit is the stricter per-image size rule that Claude applies to API requests containing more than 20 images. Two approaches keep a request clear of it on all platforms. The first is to resize every image until neither its width nor its height exceeds 3,000 px. The second is to send 20 or fewer image and document blocks combined. Documents belong in that count because Amazon Bedrock and Claude Models on Google Cloud (Google managed) include blocks such as PDFs in the threshold.